**`API Error: 502 Bad Gateway` and HTML error pages**

`API Error: 502 Bad Gateway` is an example of what Claude Code shows when a proxy, load balancer or gateway answers a request with an HTML error page. The message combines the status code with the page's title. If the page has no title, the status code's standard name takes its place. Versions before v2.1.281 behaved differently: they dropped the status code when the page had a title and printed the page's raw markup when it had none.